`web_search` and `web_fetch` are enabled together in the Anthropic Python SDK by listing both tool definitions in one Messages API call. This request to `claude-opus-5-6` gives web search a `max_uses` of 3 and web fetch a `max_uses` of 5, and turns on citations for fetched content:

```python
import anthropic

client = anthropic.Anthropic()

response = client.messages.create(
    model="claude-opus-5-6",
    max_tokens=4096,
    messages=[
        {
            "role": "user",
            "content": "Find recent articles about quantum computing and analyze the most relevant one in detail",
        }
    ],
    tools=[
        {"type": "web_search_20250305", "name": "web_search", "max_uses": 3},
        {
            "type": "web_fetch_20250910",
            "name": "web_fetch",
            "max_uses": 5,
            "citations": {"enabled": True},
        },
    ],
)
print(response)
```